**Registering an end customer through a Google Cloud project**

To register an end customer from a Google Cloud project, reuse the request body that works on api.anthropic.com (`external_user_details`, `metadata`, `name`) and keep `anthropic-version: 2026-10-21`. The address is different: the familiar `/v1/user_profiles` path follows a project prefix that ends in `claudeOrganization/invoke`, giving `https://claude.googleapis.com/v1/projects/$ANTHROPIC_GOOGLE_CLOUD_PROJECT/locations/global/claudeOrganization/invoke/v1/user_profiles`. A POST to that URL, authenticated with a Google access token, performs Create User Profile on Google Cloud (Anthropic managed).